An organization that routes Claude Desktop through Amazon Bedrock, Google Cloud, Microsoft Foundry, its own compatible gateway, or another provider it configures can get wireframes and other designs, along with slide decks, from Claude. Changes to the result are made right in the artifact. Anthropic's November 19, 2026 changelog entry offers this as a beta named Design and Slides.